**Headers for updating a work item**

*Which beta flag and version go with the work item update call?*

Update Work Item (`POST /v1/environments/{environment_id}/work/{work_id}`) is a beta endpoint of the Claude API that changes the metadata of a work item in a self-hosted environment. Anthropic's example requests for it send this pair:

```bash
-H 'anthropic-version: 2026-10-21' \
-H 'anthropic-beta: managed-agents-2026-04-01'
```

Three headers are listed for the endpoint, and each is marked optional: `anthropic-version` (a string), `anthropic-beta` (an array of `AnthropicBeta` values) and `anthropic-workspace-id` (a string). The same version and beta values appear in the example calls for the Claude API, Claude Platform on AWS and Claude Models on Google Cloud (Anthropic managed). Of those three, only the AWS example sends the `anthropic-workspace-id` header.